**Lowering plan usage from the Claude Code checkup**

To reduce how much of your plan you consume, Claude Code can review the last 7 days through the changes `/usage` recommends. Whatever Claude is able to change on its own it proposes, while the remainder arrives as advice, for example a command you run yourself. This is the usage check within `/doctor`. Three conditions apply: a Pro, Max, Ultra, Team or Enterprise plan, version v2.1.305 or later of Claude Code, and Remote Control not being connected, since the check is omitted while it is.